Firmware engineers at an e-bike manufacturer ask Claude to refactor motor-control code from their terminals all day. The company's platform developer already collects records of Anthropic staff viewing content from its Claude API rider-support bot, and he has opened a ticket to find an equivalent record for the coding sessions.

No second mechanism is needed if the engineers run Claude Code with an API key. Access Transparency covers Claude Code under that condition, because API traffic from Claude Code is covered as Claude API traffic. Where Access Transparency is enabled, a human view of those prompts or responses by Anthropic personnel generates an `anthropic_access` event on the Compliance API Activity Feed.

His existing query to `/v1/compliance/activities` with `activity_types[]=anthropic_access` picks these events up. The remaining work on the ticket is confirming that the engineers use an API key.